A cleanup script at a bike-share operator reads identifiers from a spreadsheet, looks up each Claude plugin, and logs every failure as "plugin missing." Some of those rows hold version IDs pasted into the wrong column.

The Plugins API, available to Claude Enterprise organizations through an Enterprise Admin API key, already separates these cases by status code. On a call such as `GET /v1/organizations/plugins/{plugin_id}`:

- `400` comes back when the value lacks the `plugin_` prefix. A version ID beginning with `pluginver_` or a marketplace ID beginning with `marketplace_` lands here.
- `404` comes back when the value carries the prefix but is not in the organization's inventory.

The script can send `400` rows back for correction and reserve "missing" for `404`. The lookup accepts the `read:plugins` scope.